**Computer use (Claude)**

Computer use is a Claude feature that lets Claude interact directly with a desktop environment and control a computer the way a human would. With it, Claude carries out a task itself. It is not limited to describing the steps or generating code for someone else to run. This makes automation, testing and complex workflows possible that go beyond simple text generation. Computer use should always run in an isolated environment, separate from your main system.